**Where a Managed Agents session's token totals are reported**

Running totals for a whole session in the beta Claude Managed Agents API cover tokens, caching, tools, cost and time. Tokens consumed and generated over all turns appear as `input_tokens` and `output_tokens`. Prompt cache activity is split in two: reads are in `cache_read_input_tokens`, and tokens spent creating entries are in `cache_creation`, separated by cache TTL. Tools that the server executed are tallied in `server_tool_use`, alongside `list_cost` and `active_seconds`. All of these are optional, so code should tolerate their absence. They live in the `usage` object of the `session.usage` event.